**Finding last month's deck again**

Gareth, an operations manager at a furniture wholesaler, is on a paid Claude plan. A few weeks ago he built a warehouse process diagram and a deck with Claude. The process has since changed, and he is scrolling through old conversations trying to remember where he made them.

The place to look is the Artifacts tab. Artifacts are the outputs you create with Claude, Anthropic's AI assistant: designs, decks, living documents, code, diagrams, and interactive tools. On paid plans they are saved in the Artifacts tab so that you can keep editing and sharing them. Gareth can open the tab, find the diagram and the deck, update them for the new process, and share them with his shift leads. Saving to the Artifacts tab is a paid-plan feature, and designs, decks, and living documents are themselves on paid plans.